# Troubleshooting: `/plugin` doesn't list my mod as active

**Symptom.** You run a mod in an interactive Claude Code session and nothing it adds appears. The `mods active` line in `/plugin` leaves out its name.

**Cause.** The mod's hooks module, the code Claude Code loads for the mod, did not load.

**Where to look.** An interactive session that doesn't hot-reload a plugin directory, such as one using a marketplace-installed mod, reports mod problems in the debug log. Start the session with `claude --debug` to get that log. If Claude Code refused the module, the log holds a line made of `hooks module`, the mod's name, `not loaded:` and a reason. For a mod loaded with `--plugin-dir`, it can read:

```text
hooks module first-mod@inline not loaded: disableAllHooks in managed settings
```

**What some of the reasons mean.**

| Reason starts with | Explanation |
| :- | :- |
| `disableAllHooks in managed settings` | Hooks from installed plugins were turned off by your organization. |
| `only managed plugins and built-in plugins run` | Either `allowManagedHooksOnly` is set, or a settings file other than managed settings sets `disableAllHooks`. |
| `installed plugins that are not managed load no hooks module in this mode (--bare)` | This session was launched with the `--bare` flag. |
| `another plugin of that name loads first` | A second enabled plugin shares your mod's name and holds it, which keeps your hooks module from loading. |

**If no such line exists.** When the debug log has no `not loaded:` line for your mod, move on to other causes of a mod failing to load, such as a Claude Code version that is too old.